An editor at a cookbook publisher wants to keep the long back-and-forth with Claude about an index, and Claude is still midway through a task in that Slack channel. The developer assumes that clearing the channel tonight will spare work in progress and that the conversations can be fetched later.

Neither assumption holds. Removing a channel through the Claude Tag API (beta, Claude Enterprise organizations only) deletes its Claude Tag sessions along with their transcripts, and running sessions are included. Because removal can't be undone, any transcript that must be kept has to be exported first. Transcripts name the channel by its agent ID, so that's the identifier to look for.

The deletion isn't guaranteed to be total, either: some sessions that were restarted or expired, and their transcripts, can remain afterward.